Dana, a backend developer, wants to spend one afternoon on a single Opus release without editing the environment variables her team shares. Her Claude Code runs through Google Cloud's Agent Platform (formerly Vertex AI).

The `--model` flag with a full model ID does this:

```bash
claude --model claude-opus-4-8
```

Because the value is a specific Opus version, Claude Code pins the matching `opus` alias to that version for this session. It also skips the startup check for the default model that her choice replaces. Specific Sonnet versions work the same way with the `sonnet` alias.

There are exceptions. An alias that is already pinned, for example through `ANTHROPIC_DEFAULT_OPUS_MODEL`, keeps its existing version. Starting with a bare alias such as `opus` does not count as a pin, and neither does a model ID that Claude Code doesn't recognize.